Priya, a research coordinator, connects her project folder to a Cowork task in Claude Desktop, with the task set to ask before edits. Claude can't save changes to any file in that folder, and reconnecting it doesn't help.

Her administrator has deployed the Claude Code managed setting `allowManagedPermissionRulesOnly`. Because Cowork (local mode) runs Claude Code on the member's computer, this setting reaches Cowork. In a task that asks before edits, it keeps Claude from writing to the folders a member connects until the administrator adds allow rules for those folders.

The fix belongs to the administrator, who adds allow rules for Priya's folder. Cowork tasks read only settings on the computer, meaning a `managed-settings.json` file or a Claude Code device management policy, and never server-managed settings. A Claude Desktop policy with `requireCoworkFullVmSandbox` set to `true` stops these settings from applying to Cowork.